# Worked Example: A Tuesday at Okonkwo Mechanical

The inbox-manager skill in Anthropic's Small Business plugin illustrates its handoff rules with a business called Okonkwo Mechanical and its owner, Ray. The skill is the plugin's trigger surface, because events such as bills, leads, scheduling requests and complaints reach a business by email before they are recorded anywhere else. Ray's Tuesday triage produced three handoffs.

**Ferguson Enterprises invoice #88214, USD 1,847, net 30, due Aug 12** went to `ap-processor` with the full PDF attached and nothing coded yet. The rule behind this is to pass the whole thread (attachment, sender's address, history, timestamps) and never a summary, which would lose the invoice PDF, the one part `ap-processor` actually needs.

**A Sid Harvey statement for USD 612** also went to `ap-processor`. Being a statement and not an invoice, it was flagged for Ray to confirm that it matched two bills already paid.

**A web form from an Alamo Heights homeowner, "AC not cooling upstairs,"** went to `speed-to-lead`. It had arrived at 11:40 pm and was unanswered. The message describes the sender's own problem, which marks an inquiry; a pitch would describe the sender's product and would not be surfaced. Ambiguous messages count as inquiries too, as a wasted qualification is far cheaper than a missed customer. `speed-to-lead` qualifies the lead, writes the instant reply with real meeting times and flags hot leads for a human, but it never sends on its own, so a reply waits for Ray's yes.

All three items appeared in Ray's digest under "handed off," one line each. An unmentioned handoff would have read to him as a lost email, a single instance of which, by the skill's account, undoes a week of trust.